To spare his teammates some approvals, Rafael listed tools at the top of a skill file in his documentation plugin. After upload, the plugin's rating was `privileged`, and he wants to know which line caused it.

The rating is the `reach` field of the Plugins API, available to Claude Enterprise organizations only. A version that is not `remote` (no MCP server, CLI or equivalent) becomes `privileged` if a skill, command or other Markdown file pre-approves tools through `allowed-tools` in its frontmatter. Two cases are exempt: an empty value, and a value naming only `AskUserQuestion`, `TodoWrite` and `ToolSearch`. Any other value counts.

Rafael should check the frontmatter of every Markdown file, not just the skill he edited. Narrowing `allowed-tools` removes this one trigger, though hooks, settings and other declarations can still make the version `privileged`.